After a deploy, a real-estate chat assistant starts resending whole conversations on every failure, and the resends fail too. Its error handler treats any 404 from Claude as a lost server-side conversation, but the real cause is a typo in the model name.

The assistant uses message threads (beta) on the Claude Messages API. When the API can't continue a thread, the continue request returns a 404 whose body carries a specific code:

```json
{"error": {"details": {"error_code": "thread_not_found"}}}
```

The status alone isn't enough, because a 404 for an unknown model is not a thread error. The handler should read `error.details.error_code` first and replay the conversation in a new create request when the value is `thread_not_found`. The API gives no reason alongside that code, so the handler can't learn from the response whether the thread expired or failed for another cause.